**How long does the account research that Tome automates with Claude take when a person does it by hand?**

On the order of a few hours, if it is done at the depth used for important clients. That estimate comes from Ves Stoyanov, Head of AI at Tome, in Anthropic's customer case study. Stoyanov described the work as understanding the owners' strategic priorities and initiatives, how the product relates to them, and the usual approaches to potential clients, and added: "But you can imagine that this is a process that takes in the order of a few hours if you have to do it manually, in the depth that you would go for your important clients."